Access to Enterprise Frontier Safeguards (EFS), once an organization on Claude Platform has it, can't be removed by the organization acting alone. Removal goes through the Anthropic account team. Getting access to the beta has one further effect, which is that the Compliance API turns on for the organization. It doesn't activate EFS anywhere: every workspace stays without EFS until it is turned on there as a separate step.